**Claude Code's GitHub Actions and GitLab CI/CD integrations**

GitHub Actions and GitLab CI/CD are the two CI integrations that Claude Code, Anthropic's agentic coding tool, offers for automating pull request (PR) reviews and issue triage. Either one is the best option for that purpose. They belong to the CI/CD workflows that Claude Code connects to in addition to its Terminal, VS Code, JetBrains, Desktop, and Web surfaces.